A developer at a translation service exports message text with his Claude API traces. Long documents make some spans far bigger than his tracing backend stores comfortably, and he has been trimming them with a script on his side.

The trimming limit can be set at the origin. On a telemetry destination, the OpenTelemetry endpoint created with `POST /v1/organizations/telemetry_destinations`, `traces.max_content_bytes` is the most bytes of content that one exported span can contain.

```json
{
  "endpoint_url": "https://gateway.example.com",
  "workspaces": {"type": "all"},
  "traces": {"content_mode": "content", "max_content_bytes": 2000}
}
```

Values run from 1 up to the Claude API's maximum. If he sends a value above it, the error states the maximum. `null` sets no bound, so only the API's maximum applies, and leaving the field out on create does the same. The `content` mode shown here isn't available to organizations with a data-handling restriction.